**Test up, train down, or a dead heat**

A higher test score paired with a lower train score does not immediately earn a change its place in a Claude-powered app. With few repetitions (reps) of the eval cases, `/claude-api hillclimb` regards that split result as noise. Here train is the set of cases read during iteration, and test is the set that measures the final result. Keeping the change depends on seeing the same pattern in a second run. For rounds that come out equal, the tie-break goes to whichever came later.